An internal platform team's C# service logs every failed Claude API call as "request failed". Aisha, who is on call, is tired of digging to learn why, and she wants the handler to tell the failures apart.

Specific error codes let her do that, and version 13.19.0 of the Anthropic C# SDK (2026-12-09) added several:

- `compliance_api_in_use`, for compliance settings updates
- `baa_confirmation_required`, for workspace create and update
- `inference_geo_required`, for messages
- `linked_billing_required`
- `media_download_failed` and `media_processing_failed`

The release also added error codes for JSON value limits and document text limits. After upgrading to 13.19.0 or later, Aisha can give each code its own branch and log line, for example by separating `media_download_failed` from `media_processing_failed` on her dashboard.